`--profile admin` on an `ant auth login` command directs the `org:admin` credential for Anthropic's Admin API into its own `ant` CLI profile, so routine commands don't run with elevated access. The login names `https://api.anthropic.com` as its base URL, and a second command sets the same value explicitly. That follow-up is needed because a profile that already exists keeps the base URL of its first login.

```bash
ant auth login --profile admin --scope "org:admin" --base-url https://api.anthropic.com
ant profile set base_url https://api.anthropic.com --profile admin
```